**Q: Our school uses Illustrative Mathematics. If I give one of those lessons to Anthropic's `k12-lesson-differentiation` skill, I expect the worksheets will just copy over the IM problems word for word. Will they?**

They are not supposed to. For copyright reasons, the math reference of the `k12-lesson-differentiation` skill (GitHub repository anthropics/k12-teacher-skills) tells Claude not to reproduce Illustrative Mathematics (IM) student-facing text verbatim. Problem contexts, activity narratives and cool-down prompts from IM materials must be rewritten as original content.

The skill still takes the curriculum into account. It directs Claude to check first whether the teacher is using IM and, if that is confirmed, to use IM discourse language and structures in the teacher plan. The copyright rule concerns IM's student-facing text.